**The LIMITED DATA flag**

LIMITED DATA is a flag that the `/law-student:cold-start-interview` skill, in Anthropic's claude-for-legal law-student plugin, places on the practice profile, the configuration file describing the student. It applies when fewer than 10 study materials are shared against a target of 10-20, and it means outputs will be thinner until more is added. At 3 or fewer items the skill calls for a strong LIMITED DATA caveat saying the skills will be generic until the student supplies more.